Jonas maintains an open-source Claude Code plugin and is about to ship a release. He has been switching to a second terminal to check the plugin and cut the tag.

Both steps work inside an interactive terminal session. `/plugin validate <path>` prints the validation result inline. `/plugin tag [path] [--push] [--dry-run] [--force]` creates the release tag as the shell command `claude plugin tag` does.

```text
/plugin validate ./my-plugin
/plugin tag ./my-plugin --dry-run
/plugin tag ./my-plugin --push
```

The session form of `tag` accepts `--push`, `--dry-run`, and `--force` or its short form `-f`. If Jonas supplies any other flag, or an extra argument, Claude Code prints usage instead of creating the tag.